**Our gateway isn't fully set up for Auto mode yet. What will people actually run into in Claude Desktop?**

On an LLM gateway deployment, Claude Desktop's Auto mode sessions ask the model provider by default to review Claude's actions and return a verdict on each. If your gateway or provider falls short of the requirements, users meet one of four outcomes: a card or notice about Claude Code's built-in safety check, no message while work carries on, actions marked `Blocked`, or Auto mode turns that fail.

The built-in check ends for all organizations on February 16, 2027. From then on it reviews nothing in any of the four cases, and an action that needs a review but has no verdict either waits for a user's approval or doesn't run.